**Claude just produced a great weekly news report after a lot of back-and-forth. How do I get it again without repeating all my corrections?**

Turn that work into a skill, a saved version of the process that you can trigger at any time. Stay in the same chat and ask for it directly. The Claude Academy course AI Fluency for Scientists (beta) uses this wording:

```
I would love to get a report like this every week. Set up a skill so that when I say "give me my weekly news report," you do all of this again, with my feedback built in.
```

Afterward, saying that phrase runs the report. If Claude can't save skills for you, ask it for a step-by-step guide instead.